Priya teaches mathematics and has built a set of word problems to test which language model should power a tutoring tool. Every model scores low, but when she untangles the wording herself, the arithmetic underneath turns out to be simple.

The Phase 1 audit checklist (`references/audit.md`) of the eval-audit-and-sweep skill, part of Anthropic's "Picking the Right Model" workshop in the cwc-workshops repository, has a check for this: "Difficulty comes from the problem, not the prompt." An eval, a scored set of test tasks, should be hard because its problems are hard. If a task is easy once its obscure wording is decoded, the score measures prompt-deciphering rather than the target skill. When difficulty lives mostly in the phrasing, the checklist directs Claude to suggest a rewrite that states the problem plainly and lets the problem itself supply the challenge.